**MCP config file format in the cowork-plugin-customizer skill**

The cowork-plugin-customizer skill in Anthropic's anthropics/knowledge-work-plugins repository states that a plugin's MCP config file supports both wrapped and unwrapped formats. Its example is wrapped, with the server placed under an `mcpServers` key:

```json
{
  "mcpServers": {
    "github": {
      "type": "http",
      "url": "https://api.githubcopilot.com/mcp/"
    }
  }
}
```

The skill says to use the `url` field from the results of `search_mcp_registry`, the tool that searches the MCP directory for connectors.